**Q: A server sent me `"io.modelcontextprotocol/ui": {}` in its MCP capabilities. Does the empty object mean the extension is switched off or misconfigured?**

Neither. In Model Context Protocol capability declarations, the value under an extension identifier in `extensions` is that extension's settings object, and an empty object `{}` simply indicates no settings. By listing the identifier, the server is advertising support.

The contents of a settings object aren't shared across extensions, because each extension specifies its own schema. Compare the server's empty object with a client advertising the same extension with a setting:

```json
"extensions": {
  "io.modelcontextprotocol/ui": {
    "mimeTypes": ["text/html;profile=mcp-app"]
  }
}
```

To learn which fields belong in a given settings object, read the specification of that particular extension.